Sending only a new office range to an organization's IP allowlist would drop every other range and could cut off users and systems that depended on them. The Claude Admin API (beta) does not check for those other callers. Its one such check, applied just while the allowlist is on, is that the sender's own address stays listed. This is the full-replacement behavior of `POST /v1/organizations/ip_allowlist`.